At a design agency, the office administrator has made an Atlassian Cloud account for Claude and added it to the client projects. Now a form asks for a secret, and he isn't sure where it comes from or whether he can look it up again later.

The credential for the Claude Tag **Jira & Confluence** connector is an Atlassian API token. He signs in as the dedicated account, not as himself, and creates the token at `id.atlassian.com/manage-profile/security/api-tokens`. For the **Jira & Confluence** entry, the token must be created without scopes. Atlassian shows the token only once, so he should store it somewhere he can retrieve it before leaving the page. Atlassian API tokens also expire, with a maximum lifetime of one year. He enters the token in Claude Tag's connect form along with the account's email address and his site's hostname.